**Where a break surfaces: one run against an upgraded Anthropic Terraform provider**

The breaking changes that REVIEW.md of anthropics/terraform-provider-anthropic describes show up at different points when an unchanged configuration meets a newer provider build.

**When the configuration is checked.** Narrowed validation rejects what used to pass. An enum may have lost a value, matching may have become case-sensitive, or a new length, range, pattern or cross-attribute rule may apply. `ValidateConfig` or `ModifyPlan` may now refuse a value. If an attribute has been made sensitive, outputs exposing it fail, which REVIEW.md rates as mild but still to be mentioned.

**When existing resources are read.** A changed `id` format causes `Read` to miss the resource, which drops out of state and is created a second time. A changed import ID format breaks `import` blocks and runbooks. `Read` can also turn the same API response into different state.

**When the plan is computed.** The plan may force replacement because `RequiresReplace` was added, its condition was widened, or `ModifyPlan` now requires it. It may show an update, or a diff that never converges, after a default was added, changed or removed, `Computed` was dropped, or normalization changed.

**When the plan is applied.** Here the plan is the same but the effect differs, a class that REVIEW.md says nothing in CI sees and users meet in production. A value may go to another API field or endpoint, or the request body may have a new shape. Credential and endpoint resolution may differ: the precedence among `api_key`, `auth_token`, `profile` and the `ANTHROPIC_*` variables, a variable no longer read, an organization or workspace check added or dropped, or base URL handling. `Delete` may stop treating a 404 as done, and `Read` may stop dropping a resource that is gone.